The most recent **Connection ID** beside a user's `sub` on the **User events** tab is the one to copy when ending that user's sign-in connection, their lasting link to an app under signing in with Claude (beta). If the Claude Console shows no ID for them, the user has to be asked to do it on claude.ai. Otherwise, find the row with the same ID on the **Overview** tab, open its menu, and confirm the irreversible action named **Unlink**.